Events that sellers can't register anyone for are just noise, Anthropic's field marketing team concluded, so a later version of their briefing dropped events without links. The issue first surfaced when Claude, facing an event with no URL in the spreadsheet, produced a convincing address that went nowhere. The team immediately added a rule to never invent a URL and to show a link only when it matches the sheet character for character. Adam Ward recounted this about his Claude Code sales digest on August 24, 2026.